A web developer maintains a retail site, and a marketing colleague keeps asking him about its cookies, its tags and the banner that visitors see. He wants to know whether the privacy add-on his company is considering for Claude touches those subjects at all.

It does. The DataGrail plugin in the Claude marketplace lists five tools whose names concern cookies, tags and consent:

- `fetch_cookies`
- `fetch_tags`
- `get_banner_status`
- `get_consent_privacy_policies`
- `get_consent_updates`

The first two use the `fetch_` prefix and the remaining three use `get_`. His colleague's three topics line up by name with `fetch_cookies`, `fetch_tags` and `get_banner_status`. The five are part of a set of 24 tools in a plugin that, according to DataGrail's listing, automates privacy operations tasks using agentic workflows within Claude.